# Watching what happens inside Cowork's virtual machine

Ingrid leads endpoint security at a manufacturer with macOS and Windows laptops. Staff run Claude Cowork tasks on those machines, and she wants activity inside the isolated space where code runs to show up in the console her team checks daily. The company's Enterprise plan shows Chat and Cowork as separate options.

On Team and Enterprise plans, local Cowork sessions run Claude's work on the user's computer, with code in an isolated virtual machine (VM). For these sessions, admins can run their organization's endpoint detection and response (EDR) sensor inside the VM, so activity in the VM reports to the console the security team already uses.

Two limits shape Ingrid's rollout. The capability is in beta on macOS and Windows, and it doesn't cover sessions in the cloud, which run on Anthropic's infrastructure.